**Who has the last word on instruction files in Claude Code**

An organization can have the final say over the instruction files Claude Code uses, even when `AGENTS.md` files are being added to the list. It does so with a prepended plugin that hooks `prompt.context`, the event through which plugins alter those files. Such a plugin is positioned above the built-in plugin that contributes `AGENTS.md`, which is named agents-md.